**Briefing: what the Enterprise Search plugin can reach**

**What it is.** Enterprise Search belongs to the knowledge-work-plugins repository that Anthropic keeps on GitHub. Cowork, Anthropic's agentic desktop application, is the product it was primarily designed for, and it works in Claude Code as well. It gives one place to search company tools such as email, chat, documents and wikis, so the user does not have to switch apps.

**Coverage.** Seven kinds of source can be connected, in any combination.

| Kind | What it finds |
|---|---|
| Chat | Messages, threads, channels, DMs |
| Email | Emails, attachments, conversations |
| Cloud storage | Docs, sheets, slides, PDFs |
| Wiki / Knowledge Base | Internal documentation, runbooks |
| Project Management | Tasks, issues, epics, milestones |
| CRM | Accounts, contacts, opportunities |
| Ticketing | Support tickets, customer issues |

**How coverage grows.** Each of these is an MCP connection. A user expands what Claude can search by adding further sources in the MCP settings, and answers get more complete with each addition.

**Reading the documentation.** The plugin's README names some tool categories with placeholders that begin with two tildes, such as `~~chat`, `~~email` and `~~cloud storage`. The first three rows of the table above appear under those names there. Anyone who meets an unfamiliar placeholder, or who needs to check which tools are connected, is directed to the plugin's `CONNECTORS.md` file.